A reporting assistant operates a desktop app and also has a custom tool for writing long summaries, whose input the team streams. After upgrading the computer use tool, requests come back with a 400 error.

The cause is a leftover header. A request that sends the `fine-grained-tool-streaming-2025-05-14` beta header together with the `computer_toolset_20260801` toolset returns a 400 error. The team should replace the header with a field on each user-defined tool that needs fine-grained streaming, in this case the summary tool's definition in `tools`:

```json
"eager_input_streaming": true
```

Deleting the header alone clears the error but changes behavior quietly. Without `eager_input_streaming: true`, fine-grained streaming turns off and the Claude API reports no error. The team should go through their own tool definitions and set the field on every one that relied on the header.